Claude prompt caching handles a growing conversation turn by turn when every Messages API request has `cache_control` on its final block. Turn 1 contains 10 blocks and the cache is empty, so an entry is written at block 10. Turn 2 contains 15 blocks. Nothing is stored at block 15, so the system walks backward and hits the turn-1 entry at block 10. It processes blocks 11 through 15 fresh and writes another entry, this time at block 15.